**Chat or Cowork spend for replies without the Claude Science plugin**

Chat or Cowork spend is the category for any reply in which Claude doesn't use the Claude Science plugin. This holds even inside a chat where other replies do use the plugin's tools or skills. Having plugin activity somewhere in a conversation doesn't turn the plugin-free replies around it into Claude Science spend.